**One profile ID, two spellings**

Take the user profile ID `uprof_011CZkZCu8hGbp5mYRQgUmz9`. A customer creating a key for Enterprise Frontier Safeguards (EFS) on Claude Platform enters it unchanged in an Azure Key Vault tag. In a Google Cloud KMS label, the same ID becomes `uprof_011czkzcu8hgbp5myrqgumz9`, all lowercase. Either way, the entry is an addition to the organization tag or label that Anthropic's key guide for that cloud already calls for, and its name is `anthropic-efs-user-profile`.